Pointing a Zoom Scribe batch job at an S3 prefix of audio takes three settings in the partner-built Zoom plugin's example: `"mode": "PREFIX"`, `"source": "S3"` and `"uri": "s3://example-bucket/audio/"`. These belong to the `input` object of the request body. Sending the transcripts to another S3 prefix also takes three: `"destination": "S3"`, `"uri": "s3://example-bucket/transcripts/"` and `"layout": "PREFIX"`, which belong to the `output` object. The bucket name `example-bucket` is only a placeholder.